**New to this. My hook runs `claude self-hosted-runner` as its last line and lets it run, which seemed the obvious approach. Is that okay?**

It isn't, because the orchestrator will stop the runner. In Claude Code self-hosted environments (public beta on Team and Enterprise plans), the orchestrator gives the `spawn-runner` hook, which starts on-demand runners, until `--hook-timeout` to finish, 60 seconds by default. A hook that launches `claude self-hosted-runner` on the orchestrator's host and waits for it, whether in the foreground or through `wait`, is still running at that deadline. The orchestrator then stops the hook together with every process beneath it. That includes the runner and the session's Claude process, so any turn in progress gets cut off. Have the hook submit the runner to your platform and exit 0.